Sofia, a junior engineer at a car rental firm, has two Zoom credentials in front of her, an SDK Key and an SDK Secret. She is unsure which one goes where when she creates login tokens for shared browsing.

The JavaScript examples in the partner-built Zoom plugin's Cobrowse SDK authorization reference (Anthropic's knowledge-work-plugins repository) settle it. The SDK Key goes inside the payload as `app_key`, and the SDK Secret signs the JWT (JSON Web Token):

```javascript
const agentPayload = {
  user_id: "agent_456",
  app_key: "YOUR_SDK_KEY",
  role_type: 2,
  user_name: "Support Agent",
  iat: Math.floor(Date.now() / 1000),
  exp: Math.floor(Date.now() / 1000) + 3600
};

const token = jwt.sign(agentPayload, SDK_SECRET, { algorithm: 'HS256' });
```

This example is the agent token. The customer token uses the same claims and the same signing call, with `role_type: 1` in place of `role_type: 2` and the customer's own `user_id` and `user_name`. Sofia runs both calls on the server, since the reference says never to expose the SDK Secret in client code.